Claude Platform on AWS has Resumable Messages in beta on the Messages API. The feature lets a long response pause with a resumption token and finish in a later request. Its list on this platform holds eleven models:

- Claude Fable 5.2, Claude Fable 5.1, and Claude Fable 5
- Claude Opus 5.6, Claude Opus 5.5, Claude Opus 5, and Claude Opus 4.8
- Claude Sonnet 5.6, Claude Sonnet 5.5, and Claude Sonnet 5
- Claude Haiku 5.5

No Claude Mythos model is on the list.